"Amount due" on an invoice for a web-purchased Claude Pro, Max, or Ultra plan equals the invoice total minus any applied balance. An applied balance is credit that was already on the account and was used to pay part or all of the invoice. The resulting "Amount due" figure is what Anthropic charged to the subscriber's payment method.